**What does success look like when I trade a SPIFFE token for Claude API access? Do I get my JWT back?**

You get a different credential. In Workload Identity Federation, the workload presents its JWT-SVID (the signed SPIFFE identity token) to Anthropic's token-exchange endpoint, and a successful exchange responds with an Anthropic `access_token` whose value begins with `sk-ant-oat01-`. Seeing that prefix tells you the exchange went through.

The access token's lifetime comes from `token_lifetime_seconds` on the federation rule, for example `600`. That setting governs the Anthropic token and not the JWT-SVID. The Anthropic SDKs refresh the access token automatically before it expires.